**Q: Finance wants Claude Enterprise spend tied back to the invoice and fed into our own dashboards. What's available?**

Two features cover this. Usage analytics in Claude Enterprise break spend down by person, team, and model, and the data exports closely match invoices, which helps you reconcile usage with a bill. The Analytics API makes the same data available to systems your team already uses. Anthropic's August 2026 cost guide suggests connecting it to business intelligence tools, finance systems, and internal dashboards, so that Claude spend can be evaluated alongside other costs. Usage data can also be viewed in the admin dashboard.